**My understanding is that Legal Builder Hub lets me choose how often it looks for skill updates and whether it asks before applying them. Correct?**

Yes. In the profile of Anthropic's Legal Builder Hub plugin, both choices belong to the update preferences section, which covers three settings. Check cadence can be daily, weekly or on demand. The notification channel can be Slack or in-session. The third setting is auto-update versus prompt: either the hub applies updates automatically, or it asks you before applying them. To change one of these without repeating the cold-start setup interview, run `/legal-builder-hub:customize` and choose update preferences or describe the change you want.